At the end of a quarter, the head of revenue at an HR software company sees that her team beat one rival in some deals and lost to it in others. Every rep has a different explanation, and none is written down.

The battlecard format in the competitive-brief skill of Anthropic's marketing plugin has a place for this. A battlecard is a one-page competitor reference for sales and marketing teams, and its Win/Loss Themes section records three things: common reasons deals are won against the competitor, common reasons deals are lost to it, and what types of prospects favor the competitor versus you.

She would gather the reps' accounts, keep the reasons that recur and sort them into wins and losses. The third item adds a profile of buyers, showing which kinds of prospect tend to lean toward the rival and which toward her company.